**Listing options and a default for a URL variable**

A support engineer keeps fielding tickets from people who guess at the region when setting up her company's Model Context Protocol (MCP) server. Only three regions exist, and she has been pasting the list into replies.

The MCP Registry, which is in preview, lets the `server.json` carry that list. URL template variables, the `{curly_braces}` placeholders in a remote server's `url`, support `description` and `isRequired` plus additional properties like `default`, `choices` and `isSecret`. Her `remotes` entry becomes:

```json
{
  "type": "streamable-http",
  "url": "https://api.example.com/{region}/mcp",
  "variables": {
    "region": {
      "description": "Deployment region",
      "isRequired": true,
      "choices": ["us-east-1", "eu-west-1", "ap-southeast-1"],
      "default": "us-east-1"
    }
  }
}
```

The three regions appear under `choices`, and `us-east-1` is the `default`. She leaves out `isSecret`, since a region name is not secret.